**Q: When Claude refuses a request and I resend it to a different model, do I have to pay for the whole conversation setup again?**

Not necessarily. The Claude API has a beta feature called fallback credit, built to make that second attempt cheaper. When a supported model refuses on the Messages API, the refusal can hand back a token. Attach that token to your retry on another model, and the retry is priced as though the conversation had been running on that fallback model all along.

The token has a second use as well. If the first model produced part of an answer before refusing, the token can allow the fallback model to complete that partial answer. To use the feature, send the beta `fallback-credit-2026-07-01` on both the original request and the retry.